**Q: What drives per-conversation cost in a cached, multi-turn agent? Our prompt feels wordy.**

On Anthropic's tau2-bench retail workload, wording wasn't the driver. Cost per task came from how many turns a conversation took and from the cached prefix, the prompt content that every turn re-reads from the cache.

In the first search with the Claude API skill's `hillclimb` command (September 6, 2026), prompt edits on Claude Sonnet 5 at `low` effort changed behavior but brought no durable gain. One edit said to transfer to a human only when asked. It fixed the 3 cases it targeted and broke 10 others with a generic "say what you can and can't do" template. It scored 71.9% and was reverted. These findings describe that one workload.